A theater company's directory of Claude projects greys out an entry when its removal timestamp is filled in. A stage manager deleted two projects after closing night. One turned grey, and the other simply stopped coming back from the API, leaving a stale entry.

The two were different kinds. In the Claude Compliance API for Claude Enterprise, a classic project that a user deletes stays listed, with `deleted_at` set. When a user deletes a project in the new projects experience, where one ongoing conversation holds remote sessions instead of chats, the API stops returning the project and its files, and the sessions are deleted with it.

The directory should store `is_coordinated` for each project. For `false`, it watches `deleted_at`. For `true`, no timestamp will arrive, so it compares a complete List projects walk with the saved entries.